**Message Batches requests do not accept zero-token warm-ups**

A Message Batches request on the Claude API rejects `max_tokens: 0`, the value that turns a message into a prompt cache pre-warm with no generated output. Two reasons explain the rule. Pre-warming exists to lower time-to-first-token, the wait before a response begins, and that measure does not apply to batch processing. An entry cached while a batch is processed would also likely expire before the follow-up request that needed it runs.